**Delete and a task's sessions (Claude Code Desktop scheduled tasks)**

**Delete**, on the detail page of a local scheduled task in Claude Code Desktop, removes the task. It treats the task's sessions differently. Each run of a scheduled task starts a fresh session, and the sessions that the task created are archived when the task is removed. They are not deleted along with it.